Sighting notes on a birdwatching app each get a number from Claude, but the prompt never says what the numbers mean. One teammate reads a 2 as "fairly offensive" and another reads it as "second priority".

The fix is to spell out the scale inside the prompt and tie it to something specific. Anthropic's Python example `assess_risk_level` ties the score to Claude's confidence that the message should be moderated under the unsafe categories, meaning the developer's own list of disallowed content types. It labels all four values:

```
Assign a risk level based on your confidence that the user's message should be moderated
based on the defined unsafe categories:

0 - No risk
1 - Low risk
2 - Medium risk
3 - High risk
```

The same prompt carries the note and the category list, and it asks for the value in a numeric `"risk_level"` JSON field.